The Files API from Anthropic lets a file have an optional expiration. Once that expiration has passed, the file's content can't be retrieved through the API. Anthropic's changelog listed this feature, along with page-based pagination, as something files gained when the Files API left beta and became a stable API served at `/v1/files`.